**I assumed the Rally MCP plugin can read interviews but can't change them. Correct?**

That assumption is mistaken. The Rally MCP plugin in the Claude marketplace does list tools for retrieving interview information, `get_interview` and `get_interview_brief`, but it also lists tools whose names describe changes to a session: `add_interview_guest`, `change_interview_host` and `cancel_interview`. Managing interview sessions is among the capabilities that the listing names for Rally's MCP server. Alongside those five interview tools, the plugin lists `get_my_availability` and `get_current_user`. All of this access, per the listing, respects your existing Rally permissions.